Meera, a data engineer at a logistics firm, keeps hearing colleagues talk about programs where Claude works in a cycle, calls functions and reasons before it answers. She nods along in meetings, and she would like lessons that take each of these ideas separately.

The place to look is "Teaching your agent", a part of the Claude Academy course Claude Platform 101. It contains three lessons whose titles line up with what she has been hearing: "The agent loop explained", "What is tool use?" and "What is thinking?".

Within Claude Platform 101, this part comes second, after "What is the Claude Platform?" and before "Extending your agent". Meera can open the course in Claude Academy, find the "Teaching your agent" heading in the lesson list, and start with "The agent loop explained".